# How to handle an MCP elicitation in Claude Managed Agents on Amazon Bedrock

Sometimes an MCP server cannot finish a tool call until a person acts, for example by signing in or giving consent at a link. MCP calls this request an elicitation. Claude Managed Agents on Amazon Bedrock (beta) reports it as an `agent.mcp_elicitation` event on `GET /anthropic/v1/sessions/{session_id}/events/stream`. The event is sent only on a session that a person created and whose agent names a gateway that takes the person's token.

1. **React when the event arrives.** Do not hold the request until `session.status_idle`. That status comes only when every thread in the session is idle.
2. **Identify the person.** The request is for the one who signed in through an identity provider and created the session. The session's `created_by` records them as a `person_actor`.
3. **Show them the request.**
4. **Send the answer.** Post a `user.mcp_elicitation_response` event. The tool call waits until this answer arrives or a `user.interrupt` reaches the thread.
5. **If the person needs a new link, send `accept`.** This does not guarantee a link, because a new one comes only if the MCP server asks again.

To confirm which thread is blocked, look at its `session.thread_status_idle` event. Its `stop_reason.type` is `requires_action`, and `stop_reason.event_ids` contains the id of the elicitation event.

Take care with interrupts. A `user.interrupt` that reaches the waiting thread ends the tool call with an error result, and the service applies no answer that comes after it. A stop button in your interface therefore also cancels the pending sign-in or consent step for that call.